**Q: Do I really have to write an API call to get my encryption key set up on Claude Platform on AWS? It's a one-time thing and I'd rather click through it.**

You can click through it. On Claude Platform on AWS, the Claude Console lets you register an encryption key and attach it, so a one-off setup needs no code.

The programmatic path is the set of external key routes in the Admin API, which suits automation. Each route has its own IAM action:

```text
POST   /v1/organizations/external_keys        RegisterKey
GET    /v1/organizations/external_keys        ListKeys
GET    /v1/organizations/external_keys/{id}   GetKey
POST   /v1/organizations/external_keys/{id}   UpdateKey
DELETE /v1/organizations/external_keys/{id}   DisableKey
```

Those routes are one way to manage keys, and the Claude Console is a second way to register and attach them.